**Longer-lived sessions for one group in the console**

At a seed company, the plant breeders run multi-year trials and want their old conversations kept. Everyone else is content with regular cleanup. Greta controls their settings centrally.

For Claude Desktop configured through the Enterprise Admin Console, Greta sets `chatSessionRetentionDays`, `taskSessionRetentionDays`, and `codeSessionRetentionDays`, the idle periods for chats, tasks, and Code sessions, to `3650` in a per-group permission policy for the breeders' group. She ranks that policy above the breeders' other policies. All three keys belong in it, because a key that the policy leaves out keeps the period those users already had.

If the company later wants every user's sessions kept, she sets the three keys to `3650` in the organization-wide settings and in every per-group permission policy that sets any of them. Users can still delete their own sessions.